Kwame prepares three 1:1s at a manufacturing supplier. One rep has activity only in the last two weeks, another has a huge pile of open tasks, and a third shows an enormous spike.

The manager-report skill in the Common Room plugin, part of Anthropic's knowledge-work-plugins repository, reads each case cautiously. A rep with no actions in the 8-week context before the last two weeks is labelled "new or returning", because the data can't tell a new rep from one back after a long gap. That rep isn't flagged for low numbers.

A backlog is flagged when `tasksOpen` rises week over week while tasks done fall. Open-task totals are often whole segments assigned automatically, so the change matters, not the size.

A value over 10× the rep's own weekly average usually means bulk or automated activity, and Claude says "verify before reading as performance".